A car-rental company keeps a rollback table for the damage-report instructions it uploads to the Claude API. Some rows hold long timestamp-like numbers, and others hold identifiers that start with `skill_version_`. The developer is about to drop an old beta header and wants to know which rows will still work in request paths.

The instructions are a custom Agent Skill managed through the Skills API, which is out of beta. Under the optional `skills-2025-10-02` header, a URL names a version with an epoch-microsecond string. Once the header is gone, URLs name versions by version ID, in the form `skver_...`.

Rows with the `skill_version_` prefix, captured under the beta, are accepted as input without the header. The numeric rows need replacing: wherever an epoch-microsecond version was stored, the table should hold the version's `id`, or the code can use `latest`.